**The `mcp-proxy` log check after renewal**

The `mcp-proxy` log confirms that a renewed server certificate took effect on a Claude Enterprise MCP tunnel. Read it on each install and look for `TLS certificate reloaded`, which shows up within 2 minutes of writing the new files. Helm installs have one exception: if the pods are in `Init`, delete them so that they restart, and skip reading the log for this line.